**`agents` in `query()` overrides same-named agent files**

The `agents` option of `query()` defines subagents programmatically in the Claude Agent SDK. When one of these shares its name with a filesystem-based agent (a markdown file in `.claude/agents/`), the programmatic definition overrides the file. This can make it seem as though the file failed to load. With the Python options below, a file-defined `code-analyzer` would be overridden.

```python
options = ClaudeAgentOptions(
    allowed_tools=["Read", "Grep", "Glob", "Agent"],
    agents={
        "code-analyzer": AgentDefinition(
            description="Static code analysis and architecture review",
            prompt="You are a code architecture analyst.",
            tools=["Read", "Grep", "Glob"],
        )
    },
)
```